Eight months after launch, the recipe app that Tomás maintains still depends on the model he chose at the start. Newer ones have come out since, and his cofounder keeps asking whether they would write better meal plans. Tomás hesitates, because he fears that testing one means reworking the app.

Ramp Router, an AI router in the Claude Marketplace, lists "Adapt as models change" among its capabilities. Its listing says that as models change, businesses can keep the same integration and choose the options that work best for them. Because an application talks to Ramp Router through one endpoint, a team can try new supported models and update its model choices without rebuilding the application. If Tomás builds on Ramp Router, trying a newly released model that it supports becomes a matter of changing his selection while the integration stays in place.